**Why an organization default Project in a developer's settings has no effect**

Placing the organization-wide default claude.ai Project for usage reports in a user, project or local settings file does nothing in Claude Code, and neither does supplying it through the `--settings` flag. Windows adds one more place where it is disregarded: the user-writable HKCU registry. The default takes effect only from the managed settings that an organization deploys. That restriction belongs to the `attributionProjectPolicy` key, available from v2.1.305.